Irina is building an admin panel for a university's main switchboard. Staff need to view the rules attached to the automated answering line, change them as a whole, and sometimes add or remove just one part.

The Zoom Phone API handles this at two levels, as shown in the Phone reference of the Zoom plugin, a partner-built Claude plugin in anthropics/knowledge-work-plugins:

```
GET, PATCH           /phone/auto_receptionists/{autoReceptionistId}/policies
POST, PATCH, DELETE  /phone/auto_receptionists/{autoReceptionistId}/policies/{policyType}
```

An auto receptionist's policy is read with GET (`getAutoReceptionistsPolicy`) and updated with PATCH (`updateAutoReceptionistPolicy`) on the shorter path. Policy subsettings use the path ending in `policyType`: POST adds one (`AddPolicy`), PATCH updates one (`updatePolicy`), and DELETE removes one (`DeletePolicy`). Irina wires her overview screen to the first path and her subsetting controls to the second.